# Resources in Claude for Office access policies

The Claude for Office add-in controls access to its features through `access_policies`, a JSON list of statements shaped like IAM policies. Each statement allows or denies an action, and the list determines which features a user can reach and in what circumstances. The claude-for-msft-365-install plugin, in Anthropic's anthropics/financial-services repository, presents it as the mechanism going forward.

Granularity comes from a statement's `resource`. Today a resource is a document, and its `type` is one of two values: `open_file` for the document open in Office, or `uploaded_file` for an attachment. Documents are identified by their Microsoft Purview sensitivity label, and the open document can also be identified by its file path. The `type` field is the extension point, so further resource types fit the same shape and need no new config key.

Two actions illustrate the two types. `addin.access` is the kill switch: it decides whether the add-in runs at all on the open document, judged by that document's label or path. The `open_file` scope is not limited to the kill switch, since every other feature can use it too, and a `deny` then turns that feature off while a matching document is open.

`file.upload` decides whether a file may be attached. It can look at the attached file's own label, for Office files and PDFs. Refusing such uploads takes a `deny` on `file.upload` with an `uploaded_file` resource and the identifier `{ "type": "mip_label_guid", "equals": "<guid>" }`.

Path matching serves files that cannot carry a label, such as those on a network share. A `deny` on `addin.access` with an `open_file` resource blocks a location through an identifier like this:

```json
{ "type": "file_path", "startsWith": "//fileserver/restricted/" }
```